A site reliability engineer wants Claude to help fix a pipeline that sometimes drops job results, but the pipeline reports little about itself. Sachin Malhotra's recommendation, from his September 14, 2026 article on Anthropic's test impact analysis (test selection) service, is: "Instrument your services to act as Claude's eyes and ears." He says this lets Claude hill-climb, improving step by step, and fix problems incrementally much better and faster than engineers could manually. He singles out one check: ensure that the number of continuous integration (CI) jobs coming in equals the number going out. At Anthropic, the listener that records test results fell more than an hour behind several times, many results went unrecorded, and the component that selects tests worked from stale data.